# Comparison: refusal fallback in Python, TypeScript, C# and Go

The beta refusal fallback middleware retries refused Claude message requests with entries from a fallback list. These four SDKs differ in how they pass the middleware's state object and in how they react to failure.

Python and C# scope the state to a block. In Python:

```python
state = BetaFallbackState()
with state:
    ...  # beta Create a Message call
```

In C#:

```csharp
var state = BetaFallbackState.Create();
using (state.Use())
{
    // beta Create a Message call
}
```

TypeScript hands `new BetaFallbackState()` to the `fallbackState` request option. Go creates `&betafallback.BetaFallbackState{}` and passes it with `betafallback.WithBetaFallbackState(state)`.

Suppose a non-streaming retry comes back with an error. Python and TypeScript raise it. Go also raises it, except that a 400 on a retry carrying a credit token (the token that a refusal can provide for the retry) earns one more attempt without the token first. C# is the only one of the four that proceeds to the next entry, and the error that it eventually raises is the last entry's. Its resend without the token after a 400 has two conditions: the retry had a token, and the entry contained fields other than `model`.

In all four languages the token is sent with `mode: "best_effort"`, which keeps a failed token from failing the retry.

TypeScript alone has the `onError` callback. It fires when a streamed refusal reaches your code and labels the cause in `kind`, with one of `request_failed`, `chain_exhausted` or `no_credit_token`. When the option isn't set, the error is logged.